# Decision guide: what to do when a Claude project is filling up

A project in Claude is getting close to the context window limit, and more related material still needs to go in. On a paid plan (Pro, Max, Ultra, Team, or Enterprise), retrieval augmented generation (RAG) for projects shapes the choice. RAG lets a project store and access far more knowledge, up to 10x the capacity, while maintaining the quality of responses.

**Should you stop uploading?**
No. That was the only outcome in the past, when the context window capped project knowledge and nothing more could be added at the threshold. With RAG, content can keep going in beyond that limit and the project stays fully functional.

**Should you split the material across several projects?**
Keep related documents together. Claude can draw connections between different sources when they are grouped in the same project. Adding all relevant files upfront also gives Claude more context to work with.

**Should you rebuild an older project so that it gets RAG?**
There is no need. All existing projects benefit from RAG automatically once their knowledge exceeds context limits.

**Should you keep the project small to retain other features?**
No. RAG works with all Claude features, including web search, extended thinking, and Research.

**Is there still a ceiling?**
The expansion is up to 10x, so RAG makes a project's capacity much larger but not unlimited.

| Situation | Choice |
|---|---|
| Related files, project near the limit | Keep adding to the same project |
| Project created before RAG existed | Keep using it |
| Work depends on web search, extended thinking, or Research | Continue as before |